The Kick plugin for Claude, which connects to the Kick accounting ledger, includes query tools for accounting data. Each of these names ends in `_query`. Among them are `financial_accounts_query`, `transactions_query`, `categories_query`, `classes_query` and `counterparties_query`, followed in the Claude marketplace listing by `rules_query`, `accounting_query`, `opening_balances_query` and `journals_query`.